A bakery chain's ordering agent carries notes about each branch from one day to the next. The developer built an alert that watches the conversation's event feed for trouble with those notes. It has never fired, yet some notes are plainly out of date.

The alert is watching the wrong place. The notes live in a memory store attached to Claude Managed Agents sessions (beta) on a self-hosted environment. There, the SDK's `EnvironmentWorker` (Python, TypeScript or Go) downloads each store to `/mnt/memory/<store-name>/` and syncs it on an interval, 15 seconds by default. When a mount or a background sync fails, the worker writes the failure to its log and does not report it to the session.

Troubleshooting therefore starts with the worker's log. For mount failures, lines such as `cannot create the memory store's folder` or `something already exists at the memory store's path` identify the cause.